Fetching one Zoom Phone monitoring group and fetching all of an account's monitoring groups are separate API endpoints with separate granular OAuth scopes. For the account-wide list, the scope has a `list_` prefix and a plural resource name: `phone:read:list_monitoring_groups:admin` or `phone:read:list_monitoring_groups:master`. A lookup of a single group by its ID uses the singular name instead: `phone:read:monitoring_group:admin` or `phone:read:monitoring_group:master`. Both mappings are recorded in `granular-scopes.md`, part of the Zoom plugin for Claude in anthropics/knowledge-work-plugins.